**One total or a full breakdown of Claude cost**

For a single total over a date range, send a Claude API cost request with no `group_by[]` dimensions and no `time_bucket_width`, and one aggregate row comes back. For a breakdown, name dimensions in `group_by[]`. Each combination of their values that had cost gets its own row, repeated per time bucket if `time_bucket_width` is set. No top-N cutoff applies, so paging through the results yields all combinations, ranked by spend or sorted by bucket. This is how the beta Get Cost By Dimension endpoint, `GET /v1/organizations/analytics/cost`, shapes its response.